`session.status_idled`, known as `session.status_idle` on a session's event stream, is the Claude Managed Agents webhook (beta) for an agent that is waiting on input, for example a new user message or approval of a tool permission. It is not a dependable cue for async tools. An async tool call can wait for your answer while the session stays `running`, in which case the webhook might not fire. Answer those calls as they arrive on the event stream.